A newly hired in-house lawyer at a furniture maker installs a legal plugin and immediately asks it to draft a demand letter against a copycat. Instead of a draft, she gets a message saying setup is needed, and she wants to know why.

The cease-desist skill in the ip-legal plugin of Anthropic's anthropics/claude-for-legal repository tells Claude to begin by loading the practice profile at `~/.claude/plugins/config/claude-for-legal/ip-legal/CLAUDE.md`. If that file does not exist, or still contains `[PLACEHOLDER]` markers, Claude is to stop. The reason is that the skill depends on her enforcement posture, approval matrix and practice-area mix, and none of those are configured yet.

The fix is to run the interview that writes the profile, then return to the letter:

```
/ip-legal:cold-start-interview
```